**Writing a parser for the environments list. Is the response a bare JSON array?**

No, it is an object with two fields. The Claude API's beta List Environments method (`GET /v1/environments`) puts the environments in `data`, an array of `BetaEnvironment` objects. Beside it is `next_page`, a token for fetching the following page, whose type is string or null. Your parser should therefore allow `null` there, which means the results are exhausted. When `next_page` holds a string, such as `"page_MjAyNS0wNS0xNFQwMDowMDowMFo="` in the example response, send it as the `page` query parameter of the next request.